The `update` call for Bundle repositories in the Python SDK replaces each list that it sends for a Claude Tag Bundle:

```python
import anthropic

client = anthropic.Anthropic()

result = client.beta.organization.claude_tag.bundles.repositories.update(
    "capp_011CZkZjLP1cWxj5EtMmdgbq",
    repositories=["acme-labs/*", "acme/api", "acme/web"],
)
```

A pipeline that runs this can't make the result permanent. The lists can't be locked, so a person who edits them afterward in claude.ai overrides what the pipeline set. The call is part of the Claude Tag API, in beta for Claude Enterprise organizations only.